**Decision guide: picking a skill in Workflow Builder for GoHighLevel**

Workflow Builder for GoHighLevel, a plugin in the Claude marketplace, comes with eight skills: `audit-automation`, `change-automation`, `check-automation-results`, `design-automation`, `explain-automations`, `more-gohighlevel-tools`, `publish-automation` and `trace-contact`. The four situations below arise when working in an existing GoHighLevel setup, and each points to one skill as the plugin's listing describes it.

**You do not know what automations exist or what one of them does.** Choose `explain-automations`. It lists the workflows and automations in a GoHighLevel location, and it explains a chosen one step by step in plain words.

**One person missed a message.** Choose `trace-contact`. This skill works on a single contact and finds out why that person did not get a message from a workflow, did not enter it, got stuck in it or left it.

**An existing workflow needs an edit.** Choose `change-automation`. It can alter a message text, a wait, a condition or the sending hours, and it can add or remove a step. The old version and the new version are shown before the change is saved.

**The request is not about workflows.** Choose `more-gohighlevel-tools`, which reads or changes any other part of GoHighLevel and shows everything MakeBox can do there. It is meant for cases where no other installed skill fits, so a workflow edit belongs with `change-automation` instead.